An administrator at a publishing house finished connecting Claude to the company's internal MCP (Model Context Protocol) servers last week. The credential he created for setup is still active, and he has left it alone for fear that removing it would break the connection.

In MCP Tunnels (private beta), that credential is the Anthropic API token for the Tunnels API. It is generated at claude.ai → Organization Settings → Connectors → Tunnels API. Setup uses it for two things: provisioning the tunnel and registering the organization's CA certificate. The MCP Gateway, the Anthropic-provided component running in the company's network, does not need the token at runtime. He can and should revoke it now, since the intended practice is to revoke the token once setup is finished.